Hiroshi volunteers as the coder for a community choir, whose Zoom Team Chat bot only answers messages. He wonders what should happen if Zoom someday sends his server a kind of notice he never planned for.

The Team Chat webhook guide in the partner-built Zoom plugin, in Anthropic's knowledge-work-plugins repository, recommends a `default` case in the `switch` on the event name. That case logs the unsupported event and still returns status 200 with `{ success: true }`. The guide warns that a handler missing the default case crashes on new events. For a bot like Hiroshi's, which handles only `bot_notification` (the event for slash commands and direct messages), the guide's pattern looks like this:

```javascript
switch (event) {
  case 'bot_notification':
    return handleBotNotification(payload, res);
  default:
    console.log('Unsupported event:', event);
    return res.status(200).json({ success: true });
}
```